**Proposal block (Claude for Manufacturing)**

The proposal block is a page component defined in `shared/artifact-style.md`, the house style shared by the skills in the Claude for Manufacturing plugin. It is the component for anything awaiting a yes. When a skill proposes a correction that it will not apply without approval, the proposal is shown on the HTML artifact the skill produces as well as in the chat reply. The artifact is the report or dashboard page that a user opens, reads, and saves or forwards.